**When neither choice on screen is right**

Amara manages a small property portfolio and has asked for a summary of maintenance requests. Before starting, Claude asks how to group them and offers two choices, by building or by date. She wants them grouped by contractor, and she hesitates, thinking she must pick one of the two.

Most clarifying questions in Claude Cowork are easy to handle: Claude presents a couple of options and the user clicks the one that fits. The options aren't a limit, though. If none of them fit, the user can answer in their own words.

Amara skips both choices and writes, "Group by contractor, with open requests first." On another question, where one of the offered options matches what she wants, a single click is all the answer takes.